An agent that catalogs a museum's collection works through hundreds of objects in a single conversation on Claude Opus 5.6. Old reasoning about finished objects fills the context window, and the developer wants it gone. A colleague's docent chatbot on Claude Haiku 4.5 has the opposite problem: its reasoning vanishes after each turn.

One Claude API feature serves both: thinking block clearing. Every model has a default for earlier thinking blocks, the content that holds its reasoning. Claude Opus 5.6 keeps them from all earlier turns, and Claude Haiku 4.5 keeps only the turn in progress. Clearing overrides the default in either direction, and it covers progress updates too.

The cataloging agent pays a caching cost. After a block is cleared, the prompt cache misses on messages from that block on, while the cached tools and system prompt are kept.